The operations director of a regional freight company hears that staff elsewhere share tasks with Claude inside Slack. His dispatchers want the same thing, and he needs to know which kind of account includes it and how mature it is before he answers them.

The product is Claude Tag, and as of October 2, 2026, it was in beta on Claude's Team and Enterprise plans. Anthropic's Claude changelog stated this in the entry announcing that Claude Tag works in Slack group DMs, which are direct messages among several people. The entry carried a Beta label and listed Slack as the surface and Team and Enterprise as the account types.

The director's first step is to check whether his company is on a Team or Enterprise plan. For access and settings, the changelog pointed to the Claude Tag docs.